**Q: I'm mapping error codes to statuses for the connector approval endpoint. Which HTTP statuses go with `cmek_key_disabled` and `sandbox_egress_restricted`?**

On the Admin API's Approve Connector Request endpoint (`POST /v1/organizations/connector_requests/{directory_connector_id}/approve`), `cmek_key_disabled` comes with HTTP status 400 and `sandbox_egress_restricted` comes with HTTP status 403. Both codes appear as the value of `error.details.error_code` in the response body. Because `cmek_key_disabled` shares status 400 with codes such as `connector_request_denied` and `connector_unavailable`, match on the code itself. Your mapping should also allow for the general HTTP errors that any method can return.

The endpoint is in the Connectors API, a beta that needs the header `anthropic-beta: ce-connectors-2026-09-16`. Only Claude Enterprise organizations can use it. Claude Platform (Claude Console) organizations and organizations with HIPAA readiness enabled cannot.